**Q: If my cloud provider shows up as supporting mid-conversation effort changes, can I assume whatever Claude model I use there works? And is it out of beta anywhere?**

Neither holds. Per-message effort, where a system message sets a new effort level for later turns, is marked beta on every platform that lists it, and always through the Messages API. That applies to the Claude API, Claude Models on Google Cloud, both Amazon Bedrock routes, Claude Platform on AWS and Microsoft Foundry.

Only select models are covered, and the selection differs by platform and hosting option. Claude Opus 5.6, for example, is listed for Microsoft Foundry (hosted on Anthropic) but not for Microsoft Foundry (hosted on Azure). Confirm your exact model on your exact route, since an unsupported model returns a 400 error.